**Choosing a cloud provider for External Storage**

Amazon S3 and Google Cloud Storage are the two kinds of bucket an organization can register as External Storage in the Claude API. The choice is expressed as `"aws"` or `"gcp"` in the `type` of an object that no request can leave out, `provider_config`. A readable label (`display_name`) and a user profile binding (`user_profile_id`) can be added or skipped. These three parameters form the body of the beta Create External Storage call, which needs `efs-2026-10-01` in `anthropic-beta`.

```json
{
  "provider_config": {
    "type": "gcp",
    "bucket_name": "acme-inference-data",
    "project_number": "123456789012",
    "region": "us-east5"
  }
}
```